**The unchanged-conversation rule on Claude Sonnet 5.6**

The unchanged-conversation rule applies to any Messages API application that sends thinking blocks, the parts of a response that carry the model's thinking, back to Claude Sonnet 5.6. Such an application must leave three things as they were: the earlier turns, the system prompt, and the tools. Migrations from Claude Sonnet 5.5 or Claude Haiku 5.5 have a related instruction. When a migration step changes the system prompt or tools, apply it in new conversations.